# Design note: SDK baseline for a Claude Managed Agents service

**Context.** We are building a service on Claude Managed Agents with the Anthropic TypeScript SDK and need a minimum SDK version.

**Features we depend on.**

- The agent's `web_fetch` tool config should use `url_sources`, which version 0.132.0 (2026-10-07) added.
- Workflows, multiagent configuration and thread status filtering for Managed Agents arrived together in 0.133.0 (2026-10-09).
- Agents received `execution_identity` in 0.134.0 (2026-10-14).
- Our session error handling should recognize `tool_use_limit_reached_error` and `compaction_limit_reached_error`. Both session error types were added in 1.4.0 (2026-11-02).

**Model identifiers in the SDK.** `claude-haiku-5-5` has been present since 0.132.0, a release that also typed the tool calls of the computer and browser toolsets. The identifiers `claude-fable-5-2` and `claude-mythos-5-2` were added later, in 1.7.0 (2026-11-09).

**Decision.** The baseline is 1.4.0, set by the two session error types. Should the team need the SDK release that includes `claude-fable-5-2` or `claude-mythos-5-2`, the baseline moves to 1.7.0.

**Administrative additions at this baseline.** Our operations scripts share the dependency. With 1.4.0 they get the generally available (GA) methods for analytics, spend limits and RBAC (role-based access control). From 0.134.0 they also have telemetry destinations in the Admin API and an endpoint for testing a telemetry destination. That version added the `organization_type_not_supported` error to spend limit lists, which any script that lists spend limits should handle.